Short jobs in Claude Code go smoothly for Hana, a data engineer, but her pipeline migrations stretch over many hours. Her workaround has been to quit, open a fresh session, and explain the project all over again whenever the conversation grows crowded. She wants to get more useful work out of a single long sitting.

Subagents are one of the most practical ways to get more out of longer Claude Code sessions. A subagent is an isolated assistant that takes a delegated task and works on it separately, in its own context window. Only the information Hana needs comes back, as a focused summary. During the migration she can delegate a task such as surveying the old transformation scripts, which keeps the main context window clean and the long conversation centered on the migration itself.